**Routing command-line Claude API calls through a gateway after the upgrade**

A gateway that picks the API key out of `X-Api-Key` must be changed to read `Authorization` when the Anthropic CLI moves to API version `2026-10-21`. That matters whenever `ANTHROPIC_BASE_URL` or the `--base-url` flag sends CLI traffic to such a gateway. How the key is supplied makes no difference: the `ANTHROPIC_API_KEY` variable and a key piped to `--api-key-stdin` both become bearer tokens. You can see the header by running with `--debug`, whose request log prints `Authorization: Bearer <REDACTED>` in place of the former `X-Api-Key: <REDACTED>`. The release that introduces this is `ant` 2.0.0.